**Marking success or failure without declaring the wait tool**

A tool that finishes before the application replies to Claude leaves nothing to wait for. Its first result may still state the outcome explicitly, with `status` set to `completed` for an ended call or `failed` for one that ended in an error. The Claude API allows this for every tool that the application itself runs, and the call requires no wait tool entry (`wait_20261101`) in `tools`. An immediate failure can be reported as follows:

```json
{
  "type": "tool_result",
  "tool_use_id": "toolu_01",
  "content": "No package named api was found.",
  "status": "failed"
}
```